A bike shop owner who codes on weekends is drafting a blog post about her repair-quote agent, in which a cheap model asks a smarter one for a plan partway through a job. One draft sentence claims that because this capability qualifies for zero data retention, it qualifies for HIPAA too.

That sentence needs fixing. The capability is the advisor tool, a beta feature on Claude Platform in which a faster executor model consults a higher-intelligence advisor model mid-generation. Its two data handling statuses differ. For zero data retention, it is eligible, with restrictions for Covered Models such as Claude Opus 5.6. For HIPAA, the status is "Not eligible". A `/v1/messages` request that includes the `advisor` tool is therefore outside HIPAA eligibility, and her post should report the two statuses separately.